**Q: If my VNC client throws inside a desktop tool, does the whole run crash? And who sees the message?**

The run continues, and the model sees the message. In the Anthropic TypeScript SDK's beta computer toolset, when a tool in your `BetaAbstractComputerToolset20260801` subclass throws `ToolError` (from `@anthropic-ai/sdk/helpers/beta/toolsets`) or any other exception, the model reads its text unredacted. An exception's message can carry screen content, a host name or a session token, so keep error text to fixed phrases and avoid passing raw backend messages along.

One error type behaves differently. A `ToolsetUsageError` signals a mistake in your own code or options, and it propagates and stops the run.